**The boundaries of Claude Tag's change record**

Claude Tag can be changed in two places: in claude.ai, or through the Claude Tag API. The API is in beta, its beta header is `experimental-claude-tag-2026-10-21`, and it is available only to Claude Enterprise organizations. Both routes write to the same place. A given change produces the same Activity Feed events whichever route made it, so one query of the feed finds changes from both. A few changes depart from this symmetry, and replacing a secret is one of them.

Events that come from the Claude Tag API have a recognizable actor: an `api_actor` holding the `apikey_` ID of the organization's Enterprise Admin API key.

The record has two kinds of limits. The first concerns time. The feed records a change only while the Compliance API is on for the organization. Whatever changed before the Compliance API was first turned on has no event, and the same is true of changes made during any period when it is off.

The second limit concerns the request itself. Three kinds of requests record nothing:

1. `GET` requests.
2. Requests refused before anything is stored.
3. Requests that change nothing, with one exception: a request that changes nothing but sends a secret is not covered by this rule.

Consider a nightly script that reads the settings of a Slack channel with a `GET` request and then writes back identical values without sending a secret. Neither step leaves an event, even with the Compliance API on. An empty stretch of the feed therefore has several possible explanations: nothing was attempted, the requests were reads, the writes changed nothing, the writes were refused before storage, or the Compliance API was off.